**I fetched a remote session's messages from the Compliance API and the user's email address is null. Is something wrong with my key?**

The null doesn't point to a key problem. On `GET /v1/compliance/apps/sessions/remote/{claude_remote_session_id}/messages`, the response has two parts side by side: the paginated `data` array of messages, and the session's metadata under `session`. Two metadata fields are always null on this particular endpoint: `session.user.email_address` and `session.started_by_user`. They will be empty for every session you retrieve this way. To get those values, read them from the Compliance API's remote sessions list endpoint, and use the messages endpoint for the transcript itself.